**Q: How should I pick a `max_tokens` value for a production Claude API workload?**

Find the largest legitimate response your task produces, add some headroom, and use that number. `max_tokens` is a hard ceiling on the tokens generated in one response, and it works as a backstop rather than a tuning knob. Its job is to catch the occasional runaway job, not to shape everyday output.

The reason is that the model never sees the value. A tight setting does not produce more concise answers. It produces answers cut off mid-thought with `stop_reason="max_tokens"`. For day-to-day length control, specify the output shape in the prompt, and use effort when you want fewer tokens spent on reasoning.